# Worked example: continuing, branching and rewinding in the Claude Agent SDK

A developer builds a refactoring assistant with the Python Claude Agent SDK and meets four needs over a week. Each one maps to a single field of `ClaudeAgentOptions`, whose TypeScript counterpart is `Options`.

**Monday: pick up where Friday stopped.** Friday's conversation exists as a stored session. The `resume` option, named the same in Python and TypeScript, continues a stored session. The developer keeps `cwd` pointed at the same repository, because Claude Code reads the working directory to determine which project a stored session belongs to.

**Tuesday: try a second approach.** The developer wants a branch of the session in which to explore another design. Branching is the job of `fork_session`, written `forkSession` in TypeScript.

**Wednesday: persist sessions externally.** The team decides that session persistence should be external. That is configured with `session_store` in Python and `sessionStore` in TypeScript.

**Thursday: make edits reversible.** The assistant edits files, and the developer wants to be able to take those edits back. Turning on file checkpointing with `enable_file_checkpointing` (`enableFileCheckpointing` in TypeScript) makes the agent's file edits rewindable.

| Need | Python | TypeScript |
| - | - | - |
| Continue a stored session | `resume` | `resume` |
| Branch a session | `fork_session` | `forkSession` |
| Persist sessions externally | `session_store` | `sessionStore` |
| Rewind file edits | `enable_file_checkpointing` | `enableFileCheckpointing` |

The first three options concern the session, and the fourth concerns the files that the agent edits.